**I installed the Stop hook on our self-hosted runners and thought that was all it took to get work pushed. What else is needed?**

The `Stop` hook, which runs when Claude finishes responding, only prompts Claude. It doesn't commit or push anything itself. In a Claude Code self-hosted environment (public beta on Team and Enterprise plans), two more things must be in place:

- **A git identity**: set `user.name` and `user.email` in your runner image, or start the runner with `--configure-git`.
- **Push credentials**: use Anthropic-managed git, or supply credentials through git config shipped in your image.

The hook prompts at most once per turn, and the turn still ends if the commit or push fails. When that happens, read git's error in the session and fix what it names.